**Handoff letter to the engineer taking over the slide-export feature**

Hello Tomas,

You have spent the last few months on Managed Agents, so the export code will look sparser than you expect. It uses Agent Skills on the Claude Messages API, which is a different surface. You will find no `client.beta.agents`, no `sessions` and no `environments` in it, because the `container` parameter and the code execution tool do the whole job.

An Agent Skill bundles instructions and files for one kind of task, and Claude loads the bundle when it is relevant. We use Anthropic's pre-built `pptx` skill. If customers ask for spreadsheets, PDFs or Word documents, `xlsx`, `pdf` and `docx` are pre-built as well. To see what is available, call `GET /v1/skills`. That endpoint takes no beta header, and neither does the generation call, so please leave it on `client.messages.create(...)`.

Stripped of our prompt templating, the Python request is this:

```python
response = client.messages.create(
    model="claude-opus-5-6", max_tokens=16000,
    container={"skills": [{"type": "anthropic", "skill_id": "pptx", "version": "latest"}]},
    tools=[{"type": "code_execution_20260521", "name": "code_execution"}],
    messages=[{"role": "user", "content": "Create a 3-slide presentation on X"}],
)
```

Keep `container` and `tools` together on every request if you refactor.

The second half of the feature is retrieval. The skill writes the deck inside the container, and the response gives us a file ID for each generated file. Our Python worker hands that ID to the Files API with `client.files.download(file_id)`. The small gateway service that has no SDK calls `GET /v1/files/{id}/content` for the same result.

Good luck with it,
Ines